**Our Salesforce admin is doing their half of the Claude Tag setup and asked me what values to send over. I'm new to this, so what should be on my list?**

Ask for three items, all needed for the Claude Tag Salesforce connector:

1. **Consumer Key.** This is the client ID of the connected app (or External Client App) made for Claude, and it appears on the app's **Settings** tab.
2. **Consumer Secret.** This is the same app's client secret.
3. **My Domain host.** This is your org's host name, which looks like `yourcompany.my.salesforce.com`.

The key and secret go into the Client ID and Client secret fields of the connect form in Claude Tag. The host is used twice: inside the Token URL and in the Allowed websites field.